**One stream, several models: what a Claude streaming fallback looks like**

A Claude API stream can show just one `message_start` even though more than one model took part in the answer. Each switch of model is marked by a `fallback` block, and `usage.iterations` arrives in the closing `message_delta`. This shape comes from the SDK's client-side refusal fallback middleware (beta), named `BetaRefusalFallbackMiddleware` in Python. After a refusal, it writes the next model's events into the stream that your code is already reading.